**Q: With Legacy ZDR enabled on our Azure subscription, is every Claude feature we use through Microsoft Foundry under zero retention?**

Not every feature. Legacy zero data retention (Legacy ZDR) covers the features that Anthropic's feature eligibility table marks as eligible, and the arrangement has exclusions.

Planning a feature on Foundry takes three checks:

1. Confirm in the feature eligibility table that the feature is eligible for Legacy ZDR.
2. Confirm in the feature support list for Claude in Microsoft Foundry that Foundry offers it. Eligibility and Foundry availability are separate questions.
3. Read Anthropic's list of what Legacy ZDR does not cover.

Models are a further check. Covered Models require 30-day data retention unless you qualify to use them with zero data retention, so ask your Anthropic account team whether you do.